**Q: New to Claude Max. How often do I get billed, and do I need to renew it myself?**

You don't renew anything by hand. A Claude Pro, Max, or Ultra subscription renews automatically and keeps renewing until you cancel it. If you bought the plan on the web, Anthropic issues a subscription invoice at every renewal. The timing follows your billing term: a monthly plan produces an invoice each month, and an annual plan produces one invoice per year. Subscriptions purchased in Claude for iOS or Claude for Android work differently on the paperwork side, because the Apple App Store or Google Play bills you directly and keeps the receipts in your app store account.